A nonprofit's volunteer coordinator needs three abilities: running scripts over roster files, creating tasks in Asana, and calling a lookup function that lives in the charity's own app. The developer expects three separate configuration areas and cannot work out which piece goes where.

An agent in Claude Managed Agents uses two arrays in `agents.create()`. The `tools` array declares all three kinds of tool side by side: pre-built Claude Agent tools (`agent_toolset_20260401`), MCP tools (`mcp_toolset`) and custom client-side tools. The separate `mcp_servers` array holds the MCP server connections, which are standardized third-party capabilities such as GitHub or Asana.

For the coordinator, `tools` gets an entry of type `agent_toolset_20260401`, an `mcp_toolset` entry and the custom lookup tool, while the Asana connection itself is listed in `mcp_servers`. `tools` allows up to 256 entries; `mcp_servers` allows up to 20, with unique names.